**Q: What can Claude really do in the built-in browser of Claude Desktop on third-party (3P)? Only read pages? I sometimes code in WSL, if that matters.**

A: It does more than read. When the built-in browser is on, tasks and Code sessions show a **Browser** pane where you can open and sign in to any site. Claude can use that pane to open pages, read them, click, type, fill in forms, take screenshots, and run JavaScript on a page.

WSL does matter. Claude can't use the pane in a Code session in Windows Subsystem for Linux (WSL), or in an SSH remote session. The built-in browser is also off by default, so it has to be turned on for your organization first.